**Checklist for fully withholding an organization-owned plugin**

To cut off a Claude Enterprise plugin that the organization owns while keeping the option to restore it:

1. Make the organization-wide installation setting `not_available`.
2. Clear every group setting, or make it `not_available` as well, because groups override the organization-wide value for their members.
3. Send those writes sequentially.

Dropping the organization-wide setting later brings back the marketplace default. A plugin already placed in a Claude Tag Bundle still loads there despite these steps. The group settings to handle are the ones returned by the Plugins API's `GET /v1/organizations/plugins/{plugin_id}/installation_settings`.